**The `channels` key in a Claude Code plugin manifest**

`channels` in `plugin.json` declares the message channels that a Claude Code plugin provides, such as a bridge to a chat app. Once a channel is declared, Claude Code can prompt for that channel's configuration when the plugin is enabled. Each entry binds to one of the plugin's MCP servers, as in this entry for a server keyed `telegram` in `mcpServers`:

```json
"channels": [
  { "server": "telegram", "displayName": "Telegram" }
]
```